# Code review: a cleanup step for Claude Managed Agents sessions

This Python SDK change to a report-generating service ends each Claude Managed Agents (beta) session after its last turn:

```python
retrieved = client.beta.sessions.retrieve(session.id)
print(f"Status: {retrieved.status}")
client.beta.sessions.delete(session.id)
```

**The status is printed but never used.** If `retrieved.status` is `running`, the agent is still executing, and the session can be neither deleted nor archived. To stop it, send a `user.interrupt` event on its own and wait until the status is `idle`.

**The report is lost.** The agent writes the report inside the session. Files that a session produces belong to it and are permanently deleted with its filesystem, so the download has to come first. A file written at the end of the final turn may need a few seconds after the session turns `idle` before it shows in the session's file list. Confirm that the report is listed, download it, and only then delete.

**The pull request's concern about inputs is unfounded.** Spreadsheets uploaded through the Files API survive the deletion. So do the agent, its environment, skills, vaults and memory stores, which are independent resources.

**Deletion conflicts with the debugging plan.** The team wants to reread past runs of this job, but a delete irreversibly removes the session's record, events and sandbox. Archiving blocks new events and keeps the history, which fits that plan:

```python
client.beta.sessions.archive(session.id)
```